A podcast app labels each new episode with a genre. Its shared request builder, copied between projects for years, always attaches three sampling settings: `temperature`, `top_p`, and `top_k`. The team is now pointing the labeler at Claude Haiku 5.5 and wonders which values to carry over.

None of them should carry over. Requests to Claude Haiku 5.5 (`claude-haiku-5-5`) should omit `temperature`, `top_p`, and `top_k`. The change is to leave the three fields out of the request, not to pick new numbers for them, so the team edits the builder to skip them for this model.

A setting that does apply is `effort`. Claude Haiku 5.5 has adaptive thinking on by default, meaning that the model decides when and how much to think, and `effort` steers how deep that thinking goes.